The Zoom Cobrowse SDK has three network requirements, per the zoom-cobrowse-sdk skill in the partner-built Zoom plugin. HTTPS is required, with plain HTTP working only on loopback or local development hosts. Cross-origin requests to `*.zoom.us` must be allowed. CSP (Content Security Policy) headers must allow Zoom domains, and the skill points to its CORS and CSP guide, `troubleshooting/cors-csp.md`, for that configuration.